A board-game publisher adds a second child organization on Claude Platform for its new digital studio. The existing scheduled check of Access Transparency events uses a parent-organization key, and the developer assumes that the new studio is covered automatically.

It is not. Anthropic keeps one transparency log (beta) for each organization, and one copy of the `axt-verify` verifier covers one organization. With a parent-organization Compliance Access Key, each child organization needs its own copy, with its own `--org` value and its own `--state` file, where a run saves its verified checkpoint and progress.

```bash
export ANTHROPIC_COMPLIANCE_ACCESS_KEY="<your Compliance Access Key>"

axt-verify --org <tabletop child org UUID> \
  --state /var/lib/axt-verify/<tabletop child org UUID>.state \
  run

axt-verify --org <digital child org UUID> \
  --state /var/lib/axt-verify/<digital child org UUID>.state \
  run
```

Both UUIDs come from the Claude Console, not from Compliance API responses.